"The badge disappeared. Is that good or bad?" an operations analyst at a building-permit drafting tool asks in the team chat. She flagged a city planning firm for Anthropic's review, refreshed the web dashboard, and now sees no label at all.

The Claude Console shows only **Pending** or **Rejected** for Enterprise Frontier Safeguards (EFS). When Anthropic approves a customer, the Console displays nothing, so the approval has to be read through the Claude API. The team retrieves the firm's user profile, the record created for that customer during onboarding:

```
GET /v1/user_profiles/{id}
```

The answer is in `programs.efs`. The company's backend is written in C#, where the same field is `Programs.Efs`, the name that Go also uses. A status of `active` inside it means the firm is approved.